**Comparison: three Deloitte figures on agentic AI in healthcare and life sciences**

Deloitte's 2026 State of AI in the Life Sciences and Healthcare Industry report produced three figures that Anthropic cites in its Enterprise AI Transformation Guide for Life Sciences. Each measures something different.

| What was measured | Share of healthcare and life sciences companies |
|---|---|
| Planned to deploy agentic AI in the next two years | 72 percent |
| Felt highly prepared to adopt it | 34 percent |
| Felt ready to handle the risk and governance that come with it | 28 percent |

The first row records an intention with a time limit. The other two record companies' own sense of readiness, one for adoption and one for risk and governance. Plans ran 38 percentage points ahead of feeling highly prepared and 44 points ahead of feeling ready for risk and governance, which was the lowest of the three figures.

Anthropic counts regulation among the reasons for this gap. Its guide points to frameworks like GxP, 21 CFR Part 11, FDA guidance, and the EU AI Act, which it says demand rigorous compliance.

Governance also appears at the start of Anthropic's three-step approach to AI adoption in life sciences. In the first step, "Lay the foundation," organizations build a solid base made of strategy, stakeholder alignment, and governance, before moving on to the later steps, "Launch a pilot" and "Scale impact."